Screenshots circulating online claim to show the hidden instructions behind Claude's chat app. A developer writing a knitting-pattern assistant has been saving them, hoping to study how Anthropic words instructions for Claude Haiku 4.5, but no two screenshots agree.

Anthropic publishes the real text. The system prompt for Claude Haiku 4.5 appears in the system prompts release notes at https://platform.claude.com/docs/en/release-notes/system-prompts/overview#claude-haiku-4-5, where the `#claude-haiku-4-5` anchor points to this model's entry. A system prompt is the set of instructions that a model is given for a conversation.

Its scope matters when she reads it: this is the system prompt that Claude Haiku 4.5 uses on claude.ai and the Claude apps. She should read it as the prompt for those products. Safety evaluations are recorded elsewhere, in the Claude Haiku 4.5 system card.